Late in a long code-migration session, Ruth notices that her agent no longer quotes details from the early discussion. She wants to know whether the conversation was summarized along the way, and when.

Managed Agents on Amazon Bedrock records this in the session's events. An `agent.thread_context_compacted` event indicates that context compaction, meaning summarization, occurred during the session. Besides `type` and `id`, it has `processed_at`, the time the compaction was processed.

Ruth can ask the beta List Events endpoint for just these events, newest first:

```
GET /anthropic/v1/sessions/{session_id}/events?types[]=agent.thread_context_compacted&order=desc
```

Comparing each `processed_at` value with the timestamps of the surrounding events shows her where in the conversation a compaction took place.